A user who wants an overview of an account, research or prep on it, or a snapshot of account strategy is asking for what one skill in the Endgame plugin for Claude is built to deliver. The output is an account brief, described as source-backed and intended for go-to-market (GTM) work. That skill is named account-brief, and a direct request for an account brief also falls within its stated use.